Seedance 2.0 Reference-to-Video (R2V) has native audio on by default. According to the QuickDesign skill in anthropics/claude-plugins-community, it generates a fresh voice character for each segment unless the `--reference-audio` flag locks the voice to a prior segment. For multi-segment videos the skill says always to pass the audio extracted from segment 1 as that reference. Naming it in the prompt as `@Audio1`, the label for the first audio reference, is optional.